A ceiling, in the `openshell-policy` quickstart of anthropics/claude-quickstarts, is a file that states the most network access any session of one kind of Claude Managed Agent may ever hold. Each kind of agent has one, stored at `policy/profiles/<p>/ceiling.yaml`, where `<p>` is the profile. It is written and signed by a person. The quickstart refuses a ceiling that has no signature or that was altered after it was signed. NVIDIA OpenShell's own term for the file is a boundary policy.